A university lab assistant wants students to switch between a game and a Bluetooth app on the same Cardputer-Adv, and she asks what starts up first and whether it will interfere with the radio. With the bundle installed by the m5-onboard skill in Anthropic's cwc-makers plugin, the first program is the bundle's `main.py`. It lives at `/flash/`, takes over the boot flow from UIFlow's launcher, and shows a simple menu over the apps in `/flash/apps/`. It never touches BLE itself, which leaves the BLE controller pristine for whichever app the student picks. This matters because UIFlow's default boot setting, `boot_option=1`, starts a background advertise that wedges the NimBLE controller. `install_apps.py` sets `boot_option=2` when a bundle ships a root `main.py`, so that file runs instead.